**Two web jobs, two browsers**

A recruiter has two things to do this morning. She wants a summary of a candidate profile that's already on her screen in Chrome, and she wants someone else to collect salary ranges from job boards.

The open profile suits Claude in Chrome, an extension that lets Claude work in her own Chrome browser. It's best for a page she already has open and uses accounts she's already signed in to, but she has to install the extension.

The salary hunt suits the built-in browser in Claude Desktop, which is best for work she wants to hand off. It needs no setup and uses the accounts she signs in to there or imports. It comes with Claude Desktop for macOS, Windows, and Linux (beta) on Pro, Max, Ultra, Team, and Enterprise plans, unless an organization's owner has turned it off.